ISO 8601 is the format that the instrument-data-to-allotrope skill's field classification guide requires for timestamps in Allotrope Simple Model (ASM) output. The skill belongs to the Bio-Research plugin in the anthropics/knowledge-work-plugins repository. The rule accompanies the guide's list of timestamp types, which covers measurement time, run start time, run end time and data export time, and it comes with this example:

```
2024-01-15T10:30:00Z
```